**`installation_settings.update` with the `"organization"` target (Python SDK)**

`client.organization.plugins.installation_settings.update` in the Python SDK sets a plugin's installation setting through the Claude Enterprise Plugins API. Its first argument is the target, and `"organization"` applies the value organization-wide. The object it returns includes `plugin_id` and `installation_preference`.

```python
client = anthropic.Anthropic()

setting = client.organization.plugins.installation_settings.update(
    "organization",
    plugin_id="plugin_01Hq3vX8kZcN2mB7pR4tY9wL",
    installation_preference="required",
)

print(f"plugin_id: {setting.plugin_id}")
print(f"installation_preference: {setting.installation_preference}")
```